**I was assuming the CNA TAIWAN NEWS connector for Claude only pulls CNA's own reporting and nothing from outside. Is that right?**

That assumption is mistaken. The marketplace listing for 中央社新聞 CNA TAIWAN NEWS says the data also includes publicly available information from third parties, and it names government bulletins and fact-checking reports as examples. That outside material sits alongside the connector's other content, which the listing describes as more than four million news releases, over forty thousand world yearbook entries and more than three million news photos. So Claude, working through this connector, is not limited to material produced by Taiwan's CNA (中央社).